**A few of us use Claude Code against Claude Platform on AWS. I expected a dedicated dashboard for it in the Claude Console. Where do those numbers live?**

They're on the **Usage** page. The **Claude Code** page isn't available on Claude Platform on AWS, so Claude Code usage is viewed in the general usage view and has no screen of its own. **Usage** presents token usage by model, workspace, and dimension, and the Developer role has read access to it. Expect a short delay when checking recent activity: data can take a few minutes to appear after a request, so a missing figure right after a run may simply not have arrived yet.